**A lookup that finishes at once and labels its outcome**

An inventory lookup returns in a moment, and the developer wants the result to state how it ended:

```json
{
  "type": "tool_result",
  "tool_use_id": "toolu_03",
  "content": "14 units in stock.",
  "status": "completed"
}
```

The Claude API accepts this as the call's first result, and `"failed"` would be equally valid for an error. Every tool that the application itself runs may do this, not just async ones. Because the call ends with its first result, it has no need for the wait tool, which serves running and late results.